Calling the tools of a remote MCP server from Claude requires no MCP client of your own, because the MCP connector on Claude Platform makes the connection. Local servers, MCP prompts and MCP resources are examples of cases where you run a client yourself. MCP types and Claude API types then have to be converted in both directions, which is the job of the SDK's client-side MCP helpers.